**Q: Existing Compliance Access Key works for the Cowork and Claude Code session endpoints, no new integration. Correct?**

Yes. Anthropic stated on August 11, 2026 that coverage for Claude Cowork and Claude Code is included with Claude's Compliance API and uses your organization's existing Compliance Access Key, with no separate integration to build. The next step depends on your current setup. An organization that already has the Compliance API enabled can query the new session endpoints directly; these are the endpoints that return a consolidated transcript for each Cowork or Claude Code session. An organization that has not enabled it yet should review the Compliance API documentation to turn it on.